**Q: Plan is sitting in the Claude Code sidebar. Keys to run it? Keys to leave a note on one line?**

Both start from an empty prompt input once the plan is ready.

To carry out the plan, press `Enter`.

To comment on a line before that:

1. Press `→`.
2. Use `↑` and `↓` to select the line.
3. Type your comment.
4. Press `Enter`.

Be deliberate about the order, because `Enter` in the empty input is the key that carries out the plan. These keys belong to the plan sidebar that `/plan` can open in Claude Code v2.1.346 or later. The sidebar appears only when the session starts in fullscreen mode in a terminal at least 110 columns wide.